**Data separation in Claude prompt caching**

Data separation in Claude prompt caching rests on hashing and on isolation. Each cache key is generated from a cryptographic hash of the prompt up to the cache control point, which means only requests with identical prompts can access a given cache. Caches are never shared across organizations, even for identical prompts, and some platforms also isolate them by workspace within an organization. `cache_control` is safe to use anywhere in a prompt.